**`linked_organization_spend_limit_reached` despite available credit**

Receiving `linked_organization_spend_limit_reached` (HTTP `402`) from the Claude API is compatible with a customer balance above $0 USD. In Claude Platform linked billing (beta), some credits can't be used to pay for requests that your app bills to the customer. Timing is a second explanation: a credit purchase can take some time to apply, so a request sent shortly afterwards may be refused with the same code. In that case, wait and try again later.